A genomics lab's assistant starts sequence alignments that run for many minutes, and its current code freezes the whole conversation until each one returns. Async tools on the Claude Messages API let that work run in the background on models that support them. The SDK's tool runner doesn't support async tools, so the application calls the API in its own loop.

A complete loop has four duties. It replies to a slow call at once with a running result, which marks the work as still going. It holds `wait` calls, leaving them unanswered until a running call finishes or the time limit passes. It delivers late results, the outcomes that arrive afterward. It closes any call that it stops. The loop also keeps going when Claude ends its turn while an alignment is unfinished.